**Q: I'm writing my first decider for srt-proxy. Who talks first, and where does my domain allowlist go?**

Anthropic Sandbox Runtime's `srt-proxy` speaks first, with exactly `{ "t": "hello", "proto": 1 }`. Your decider, the process that rules on requests, answers with the same version and two egress lists, and nothing else:

```json
{
  "t": "hello",
  "proto": 1,
  "allowedDomains": ["api.example.com", "*.example.org"],
  "deniedDomains": []
}
```

An entry is a lower-case DNS name, a `*.` wildcard of two labels or more, or an IP literal, and each may carry an optional `:port`. A CONNECT to a host outside the lists, or to one on the denied list, is refused with 403 without asking the decider.